`IDENTITY_WORD` is one of the lists of words that Claude Code's privacy mod counts as declaring who is calling; such a word found with the user's email address gets a tool call refused. It holds `set_identity`, `identity=` (so `EDGAR_IDENTITY=` matches), `--identity` and `mailto=`. It also holds site words that catch an address given by position: `sec_edgar`, `edgartools`, `browse-edgar`, `from edgar import`, `import edgar` and `sec.gov`. A bare `edgar` does not count, since a person's name or home folder can be one.